A shop assistant looks after the software for a small Etsy store that sells printed tote bags. The owner wants to try a Claude plugin for changing many listings at once, and the assistant, who keeps a list of the tools the shop uses, asks which outside service it links to.

The marketplace page for Bulk Edit Listings for Etsy answers this under "What's included". The plugin comes with a connector, a link to an outside service, called Makebox, and it connects to `mcp.makebox.ai`. That is the name and address for the assistant's list. Alongside Makebox, the plugin includes skills for bulk changes to prices, tags, attributes and shipping profiles, and for scheduling and undoing edits.